**A report a supervisor can act on**

Knowing what to go fix is the outcome intended for the quality manager or supervisor who reads about mismatched plant data, and it depends on findings being put in the plant's own vocabulary instead of an engineer's. "If it reads like a diff, it has failed" is the test set for that writing. It is the standard that the `data-consolidate` skill in Claude for Manufacturing gives Claude for its data quality report.